Reordered keys count as a changed prompt in Claude API prompt caching, because the cache compares the bytes of the prefix and not their meaning. A product table or settings object written into the prompt therefore has to come out identically each time. Two Python habits break that without any warning: looping over a `set`, and calling `json.dumps(d)` with no `sort_keys=True`. Both are forms of non-deterministic serialization.

```python
# Both lines can render different bytes across requests
system += json.dumps(d)
system += ", ".join(tag for tag in tag_set)  # tag_set is a set
```